The **Verify issuer** action dry-runs your issuer configuration before the Claude Console's Connect workload wizard creates anything. It belongs to Workload Identity Federation setup for the Claude API, and it is optional. Verification confirms that Anthropic can fetch and parse the JWKS, the public keys that verify your identity provider's JWT signatures, from the URLs you entered. Reachability problems and configuration mistakes therefore surface early.